**Pre-approving a custom tool and hiding a built-in one**

If you want a built-in tool gone from Claude's context in a Claude Agent SDK application, name only the built-ins you want to keep, and pass that list as the `tools` array. If instead you want Claude's calls to one of your custom tools approved in advance, add the tool to your allowed tools. For a `get_temperature` tool on a server keyed `weather`, the TypeScript option reads `allowedTools: ["mcp__weather__get_temperature"]`, and Python uses `allowed_tools`.